# Timeline: The Short Life of `/mnt/memory/user-preferences`

This timeline follows one memory store directory through a Claude Managed Agents session (beta) on a self-hosted environment. The team uses the sandbox-per-session pattern, which gives each session a sandbox of its own.

**Image build.** The sandbox image gets a `/mnt/memory` that the worker's user can write to. That parent is the only memory directory prepared ahead of time. Nobody adds `user-preferences` beneath it.

**Session creation.** The application lists the store in `resources` (`Resources` in C# and Go), just as it would for a cloud environment. The limit is 8 stores per session.

**Worker launch.** The team's own launcher starts the worker to handle the work item, the job a worker claims for a session. A launcher of this kind has to forward the work item's secret to the worker.

**Claim.** The worker creates the directory at the store's `mount_path` (`mountPath` in Java and PHP, `MountPath` in C# and Go). Here that is `/mnt/memory/user-preferences`. If the path were already occupied, the worker would fail the work item, and an empty directory would be enough to cause it.

**During the session.** The worker downloads the store into the directory and syncs the agent's changes back. On a cloud environment Anthropic's infrastructure does this work, while on a self-hosted one it falls to the worker.

**Finish.** Done with the session, the worker removes the directory. The team never bind-mounted it to the host and did not need to, since the lasting copy of each memory is in the store.